Some problems have no fixed path to an answer, such as work in mathematics or scientific discovery. For Claude Fable 5.2, these open-ended problems are where the highest effort level, `max`, is most reasonable. Effort is the control over the model's thinking, tool calls, turn duration, and token use. Outside of such problems, `max` serves a team that wants to measure the model's ceiling, or the rare job where time and tokens don't matter. Its turns run slowly and use many more tokens than `xhigh`.